Haiku-to-Haiku model switching on the Claude Messages API has a different result in each direction. What differs is the fate of thinking blocks, the content blocks that hold a model's reasoning.

| Conversation moves | Reasoning |
|---|---|
| Claude Haiku 4.5 to Claude Haiku 5.5 | Kept |
| Claude Haiku 5.5 to Claude Haiku 4.5 | Claude Haiku 5.5's blocks are dropped, with no error |

The drop happens because Claude Haiku 4.5 can't read the thinking blocks that Claude Haiku 5.5 writes, so the API removes them from requests to the older model.